**Refusal fallback middleware and fallback model settings**

The Claude SDKs' client-side refusal fallback middleware (beta) doesn't adapt your request's settings to the fallback model, the model that a retry is sent to. If that model doesn't support the effort level or `speed`, the retry returns its 400 error, so set those values on the fallback list entry. One setting is the exception:

```json
{"thinking": {"type": "between_tools"}}
```

The middleware sends this as `disabled`, unless the entry's own `thinking` applies.